A developer at a bicycle repair chain is writing a Python program for mechanics. A mechanic describes a noise, Claude suggests a likely cause, and the program decides what to ask next: check the chain if Claude points at the drivetrain, check the pads if it points at the brakes. He can't write the whole sequence of prompts in advance.

The Python Agent SDK gives two ways to interact with Claude Code, and his case calls for the `ClaudeSDKClient` class rather than the `query()` function. `ClaudeSDKClient` is the choice for interactive applications such as chat interfaces, and for any program whose next action depends on Claude's response. His program meets both descriptions. The class reuses one session across multiple exchanges and continues the chat automatically, while `query()` is intended for one-off tasks with a single exchange.